**Q: Would an Enterprise Admin API key with project tag scopes skip projects that members marked private?**

It wouldn't. Both project tag scopes act on projects across your whole organization, and private projects are included. The Admin API for project tags is in beta, and its two scopes split the work this way:

- `read:project_tags` shows your organization's tags, the list of values for each tag, and which tags each project carries.
- `write:project_tags` adds values to a tag's list, and sets tags on a project or removes them.

Not sure your organization can use project tags? The Claude Help Center article [Track spend by cost code with project tags](https://support.claude.com/en/articles/18251257-track-spend-by-cost-code-with-project-tags) says which organizations can.